**Release cycle overlap in the MCP project**

The release cycle overlap in the Model Context Protocol (MCP) project lasts two months. In that period the secondary release manager of the current release is also the primary release manager of the following cycle, and leads its planning together with the new secondary. Accountability for the current release stays with the outgoing primary release manager until publication. On release day, the release managers complete the handoff notes, which list outstanding issues and the owner of each.